# Side by side: Claude Sonnet 5.5 and Claude Sonnet 5.6 on thinking

The version numbers are adjacent, yet these two models treat a request to switch thinking off very differently on the Claude API.

| Question | Claude Sonnet 5.5 | Claude Sonnet 5.6 |
|---|---|---|
| Can thinking be off? | Yes, at `high` effort or lower | No, it is always on |
| Result of `{"type": "between_tools"}` | Accepted | 400 `invalid_request_error` |
| Starting point for minimal thinking | `"between_tools"` | `low` effort |

**Claude Sonnet 5.5.** This model uses `"between_tools"` where Claude Opus 5 and Claude Haiku 5.5 use `"disabled"`. Given `{"type": "disabled"}`, it returns a 400 that names the replacement and explains two effects: the model does not think before responding, and the short updates it writes between tool calls come back as thinking blocks. No other model accepts `"between_tools"`. The refusal elsewhere is `"thinking.type.between_tools" is not supported for this model.`, and the cure is a thinking type that the model in question accepts.

**Claude Sonnet 5.6.** That refusal is longer here, because it continues with the guidance given by models that always think: use `"thinking.type.adaptive"`, and set `"output_config.effort"` to `"low"` to minimize thinking.

**What a move from 5.5 to 5.6 involves.** Thinking can add cost and latency, and starting at `low` effort limits both. Progress updates, the notes written between tool calls, also behave differently. On Claude Sonnet 5.6, any update longer than a sentence or two arrives as an empty `thinking` block until the request sets the display value to show it.